**Exactly which credential paths does Claude Code's Bash sandbox hide by default?**

On macOS, Linux, and WSL2, with Claude Code v2.1.341 or later, sandboxed shell commands can't read these by default:

- SSH: `~/.ssh`
- AWS: `~/.aws`
- Google Cloud: `~/.config/gcloud`
- Azure: `~/.azure`
- Okta: `~/.okta`
- Vault: `~/.vault-token`
- Terraform: `~/.terraform.d/credentials.tfrc.json` and `~/.terraformrc`
- GnuPG: `~/.gnupg`
- Claude Code: its own sign-in token files

SSH is only partly hidden: `known_hosts`, `allowed_signers`, and up to 100 `*.pub` files inside `~/.ssh` stay readable. Some Claude Desktop sessions leave all of these locations readable, and anything running outside the sandbox, such as Claude's Read tool, can still read them.